**I already have `@anthropic-ai/sdk` in my project, so I figured the Microsoft Foundry client was included. Am I missing something?**

You're missing one package. The Anthropic TypeScript SDK supports Microsoft Foundry through its own npm package, which needs a separate install:

```bash
npm install @anthropic-ai/foundry-sdk
```

It provides the `AnthropicFoundry` client, which is the one to use when you reach Claude through Foundry from TypeScript. The `Anthropic` client in `@anthropic-ai/sdk` is for the direct Claude API. The SDK's other cloud platforms work the same way, each with a dedicated package: Amazon Bedrock has `@anthropic-ai/bedrock-sdk`, for example, and Claude Models on Google Cloud (Google managed) has `@anthropic-ai/vertex-sdk`.